**Do I have to declare beta headers in my Terraform configuration?**

Usually not for the basics. Headers that a beta API expects on all of its calls are already handled when you use a `beta_` resource type in the Anthropic Terraform provider. The case that needs action is an additional beta header beyond those, such as one tied to just one argument of the resource. Check whether that resource type offers an argument named `betas`, and if so, put the extra header in that list.